A developer inherits a dashboard that charts Claude organization events by type. The line for age checks has gone flat, and she plans to delete that branch of the parser as dead code.

The flat line has a plain cause. In the Claude Compliance API, the activity type `age_verified` ("User age was verified") is retired, and the `GET /v1/compliance/activities` feed no longer records age verifications. The absence of new entries therefore says nothing about whether verifications happen. The parser branch is still worth keeping, because activities of this type recorded earlier are still returned. A job that reads older history can meet them, and she can fetch them directly:

```
GET /v1/compliance/activities?activity_types[]=age_verified
```